Organization administrators are the people whom Users of a Claude for Work account (Team or Enterprise plan) should consult about Claude usage policies. The customer organization maintains control over its Users' data, and Anthropic only processes that data to provide the service on the organization's behalf, according to their agreement. Questions about the policies for using Claude within a team therefore go to the administrators of the User's own organization.